Nadia administers Claude Team for a property management firm. She has barred one action in a connected app and worries that a script Claude runs remotely could sidestep her rule. Meanwhile, a leasing agent complains that Claude won't send a finished report file to that app.

In the unified Claude experience (Chat and Cowork unified), connector policies such as Blocked and Always ask are set in Organization settings > Connectors. Anthropic enforces them outside the cloud environment, on every connector call, so the check doesn't happen where the script runs.

The agent's problem involves two beta settings on the same page. File uploads to connectors controls whether Claude can send files to connected apps, and File downloads from connectors controls whether Claude can save files from them. Both are off by default, so Nadia turns on the upload setting to allow the report.